**Q: Two data sources for a Claude insurance bot: a huge library of coverage explainers, and each customer's current policy details. Same pipeline for both?**

No, split them by the kind of data. The library is a fit for Retrieval Augmented Generation (RAG), in which the information relevant to a query is retrieved rather than everything being placed in the prompt. RAG suits large amounts of static and dynamic context that would be costly and slow to send with every request.

A customer's policy details, like an account balance, count as real-time information, and embedding-based RAG is not sufficient for such queries. Use tool use there: Claude signals that a tool should run with certain arguments, your application runs it, and the live result goes back to Claude. One chatbot can use RAG for the explainers and tools for the policy lookups.